Seat consumption starts at the invite stage for Claude Enterprise plans that draw members from a finite pool of purchased seats: a pending invite already holds a seat. With none free, creating an invite through the Admin API fails with a 400 error and no seat is purchased. Three events put a seat back in the pool, namely withdrawing the invite, letting it expire, or removing the member later on.